`use Anthropic\Client;` imports the client class of the Anthropic PHP SDK, the entry point for Claude Managed Agents calls under `$client->beta`. Constructing it as `new Client()`, with no arguments, makes it resolve credentials from the environment. It can draw on the `ANTHROPIC_API_KEY` variable, the `ANTHROPIC_AUTH_TOKEN` variable, or a profile created by running `ant auth login`.

```php
use Anthropic\Client;

$client = new Client();
```